**Saving an MCP Inspector CLI result to a file**

To keep the response from a Model Context Protocol server on disk, the MCP Inspector CLI can send the result to a named file in place of stdout. Unless another format is chosen, the file holds the entire result as pretty-printed JSON. The destination is set with `--output <path>`, and the default file format corresponds to `--output-format json`, stated explicitly here for a stdio server started by `node build/index.js`:

```bash
mcp-inspector --cli node build/index.js --method resources/list \
  --output resources.json --output-format json
```